`deployment.archived` has more than one route in Claude Managed Agents webhooks (beta). Archiving the deployment directly triggers it, and so does archiving the agent that the deployment uses. Deleting the agent behaves differently: a scheduled deployment gets archived when its next scheduled run comes around, while a deployment that has no schedule is not archived automatically.